An administrator at a small architecture firm gets a puzzled message from a colleague. The colleague refilled his Claude usage with a free offer and expected the cap on the firm's combined usage to be lifted too, yet it hasn't moved.

This is how a limit reset is meant to work. A limit reset is an offer given occasionally to eligible Claude plans, and it restores five-hour, weekly or Fable usage depending on the type shown. Some Claude Team plans additionally have shared daily and weekly limits, which count the total usage of the whole team. A limit reset doesn't clear those shared limits. The administrator can warn other members before they click "Reset for free" in Settings > Usage in the hope of freeing the team's shared allowance, since a used reset can't be undone.